**Earlier reasoning disappears when a second account resumes the chat**

Picture a service with two unlinked accounts, where either may pick up a saved conversation. With Claude Sonnet 5.6, a conversation resumed by the account that didn't create it loses its thinking blocks, since the Messages API discards them there. The fix is to route every replay through the account where the conversation started; a linked account can also use the blocks. Check for this when upgrading from Claude Haiku 4.5 or from Claude Sonnet 4, 4.5, 4.6 or 5, because thinking blocks are now tied to their account.